**Finding gaps in a SIEM's attestation record**

Suppose a security control changes and your SIEM (security information and event management system) has no event for it yet, because the Compliance API's Activity Feed sent the activity late. The reverse also happens: a stored event describes a change that the Security posture endpoint no longer reflects, since that endpoint has no history. Comparing the two every day exposes what your store lacks, and this comparison is the Security posture daily check. You have no need for it if current results are all you report.